**Beta status decides the client path for compaction in C#**

Because compaction on the Claude API is still in beta, its status shapes three parts of a C# call. The request opts in by listing a beta flag, it travels over the beta client path instead of `client.Messages`, and the reply comes back in a beta type. In the Anthropic C# SDK the flag is the string `compact-2026-01-12`, placed in `Betas`. The reply type is `BetaMessage`, and the method to await is `client.Beta.Messages.Create`.

```csharp
// betaParams has Betas = ["compact-2026-01-12"]
BetaMessage resp = await client.Beta.Messages.Create(betaParams);
```